**Q: I'm an org owner in Claude for government and want to make my own tier, but I see no button for it. Am I looking in the wrong place?**

The place is **People > Tiers** in the organization admin portal, where you click **New seat tier** and fill in the form. That creates a self-managed tier, meaning one your organization defines itself.

The button depends on a tenant-level setting. Your organization can create, edit, and delete self-managed tiers only if your tenant has allowed organizations to manage their own seat tiers. If **New seat tier** is missing, ask a tenant administrator to turn that setting on. If the setting is already on and the button still doesn't appear, contact your Anthropic representative.